**First time wiring my own function into Claude through the Messages API. What goes where?**

There are three steps in the exchange. First, define your custom tool in the request's top-level `tools` parameter, giving it a `name`, a `description` and an `input_schema` (a JSON Schema object for its parameters). Second, read Claude's response: calls to your tool appear as `tool_use` blocks, each with the tool's name and input. Third, send what your function produced back to Claude as `tool_result` blocks in the next request.

The result travels in a new request, so a tool call and its answer span two API calls. Custom tools are available on every Claude model. Managed Agents handles them differently, with events in place of these blocks.